**Q: What fields come back from a Lukka Prediction Markets Data MCP query?**

You get structured data. Lukka Prediction Markets Data MCP, a connector in the Claude marketplace, lets you ask for markets on a topic, for a specific event, or for a price history. Its listing describes these returned items:

- Events come with their outcomes.
- Pricing is given as current and latest, with bid/ask.
- Open interest is included.
- Traded volume and trade counts are reported over 1-hour and 24-hour windows.
- Price history is in OHLC form (open, high, low, close) and is provided per outcome.

The data is normalized across several prediction market venues, including Kalshi and Polymarket.